**Team conventions for custom tool modules (Claude Managed Agents, TypeScript SDK beta)**

These rules apply to any service of ours that executes custom tools through the session tool runner, the SDK helper that runs allowed custom tool calls for a Managed Agents session and sends back their results.

**1. Define tools with `betaZodTool`.** Import it from `@anthropic-ai/sdk/helpers/beta/zod`, and import `z` from `zod/v4`. Fill in four fields: `name`, `description`, `inputSchema` (a Zod schema) and an async `run` function that returns the result.

```typescript
import { betaZodTool } from "@anthropic-ai/sdk/helpers/beta/zod";
import { z } from "zod/v4";

const runTests = betaZodTool({
  name: "run_tests",
  description: "Run the test suite",
  inputSchema: z.object({ test_path: z.string() }),
  run: async () => "All 42 tests passed.",
});
```

**2. Copy the name from the agent.** If the agent declares a custom tool called `run_tests`, the definition uses that same string.

**3. Create the runner from the session ID plus options.** We write `client.beta.sessions.events.toolRunner(session.id, { tools: [runTests], maxIdleMs: 0 })`. The zero means the runner has no idle timeout.

**4. Give each half its own off switch.** The runner stops with `runner.abort()`. Our event loop, `followSession`, receives the signal of an `AbortController` and passes it to its requests. The controller is aborted in `finally`, so cleanup happens on success and on failure. Below, `runTools()` is our function that iterates the runner.

```typescript
const stop = new AbortController();
try {
  await Promise.all([runTools(), followSession(stop.signal).finally(() => runner.abort())]);
} finally {
  stop.abort();
}
```

**5. Keep `@anthropic-ai/sdk` on the latest release.** Reviewers treat a stale version as a safety defect, because an older runner can run a call that was denied.